**Actor ID attributes in `anthropic_service_accounts`**

`created_by_actor_id`, `updated_by_actor_id` and `archived_by_actor_id` are read-only String attributes on each item of the `anthropic_service_accounts` data source in the Anthropic Terraform provider. Each holds the tagged ID of an actor, an ID that begins with the prefix `user_` or `svac_`. In order, they identify the actor that created the service account, the actor that last updated it and the actor that archived it.